A channel manager in Claude Tag is a member of a Claude organization who can set up Claude in specific Slack channels without the Owner role. Channel managers are available on the Enterprise plan, and you name them one channel at a time. They are the way to delegate one channel's setup, whereas the **Claude Tag Admin** custom-role permission delegates Claude Tag administration more broadly.